# Worked example: one gap through the policy-redraft skill

This walk-through uses the sample change that ships with the `/regulatory-legal:policy-redraft` skill in Anthropic's claude-for-legal repository: adding biometric identifiers to a policy's §2.1 PII definition.

**Rule text.** Suppose the user pastes the regulation into the conversation. The skill has Claude tag it `[user provided]`. The other two accepted forms are `policy-diff` output, where the rule is already extracted and tagged, and a fetched regulation noted with a provenance tag.

**Status check.** Claude next looks for three red flags that the rule may not be in force. One is a rule more than 12 months old. Another is a politically contentious final rule, since major rulemakings are frequently challenged. The third is an applicability or compliance date more than 30 days past with no confirmation that it wasn't delayed. Any flag calls for a search of a research MCP, the web if search is enabled, or the Federal Register docket for delays, stays, injunctions, rescission proposals, vacatur or amendments. Suppose the rule is verified as in force, so drafting proceeds.

**Markup.** The insertion is bold, and an inline comment gives the reason, which the skill defines as the rule, the cite and the gap being closed:

```
…names, addresses, SSNs, **biometric identifiers**…
[Change: added biometric identifiers to the PII definition per COPPA 2025 amendments, 16 CFR 312.2 (effective Apr 22 2026) [verify]]
```

A deletion would be shown as `~~struck text~~`.

**A second problem.** Suppose another provision is clearly out of step with the rule but was not part of the original gap. The skill says not to fix it silently. It goes in the reviewer note in this form:

```
While redrafting for [GAP-ID], I noticed [other provision] appears to have a related issue with [requirement]. Not included in this redraft. Consider a follow-on gap.
```